Body text set in FreeSans, under headers set in FreeSerif Bold, is the font pairing chosen for a natural and grounded, forest-inspired theme published by Anthropic. That theme is Forest Canopy. It is part of theme-factory, a skill in the anthropics/skills repository on GitHub, where each skill is a self-contained folder of instructions, scripts and resources that Claude loads dynamically.